**The "Update" button in Settings > Billing (Claude Pro, Max, self-serve Team)**

On a Claude Pro, Max or self-serve Team plan, the "Update" control in Settings > Billing is the way to change the billing address. It appears to the right of the current payment method. The change goes through the payment method because, on these plans, the billing address is automatically set to match the payment method's billing address.